**Briefing: Claude.ai drops a fallback for finding OAuth authorization servers**

A draft deprecation announcement in Anthropic's anthropics/claude-ai-mcp GitHub repository, the communication hub for Model Context Protocol (MCP) integration in Claude.ai, describes a change in how Claude.ai locates the OAuth authorization server for an MCP server.

**What changed.** Effective January 8, 2026, Claude.ai no longer attempts path-aware authorization server metadata (`auth_server_metadata`) discovery for MCP servers that do not implement Protected Resource Metadata (PRM). Path-aware discovery means adding a path after the well-known metadata address. PRM is the mechanism through which an MCP server returns an `authorization_servers` value naming its authorization server.

**Why.** The draft presents the removal as part of Claude.ai's adoption of the 2025-11-25 MCP specification.

**Who is affected.** The change reaches MCP servers that depended on addresses of the form `/.well-known/oauth-authorization-server/{path}` instead of implementing PRM.

**What stays the same.** Root-based discovery at `/.well-known/oauth-authorization-server` is unchanged. So are the default endpoint conventions `/authorize`, `/token` and `/register`.

**What to do.** For servers whose OAuth authentication stopped working after January 8, 2026, the draft lists two actions. The first is to implement PRM so that the server supports the standard OAuth discovery flow defined in the 2025-11-25 MCP Authorization specification. The second is to review the authorization server metadata and make sure that the OAuth endpoints are correctly defined and discoverable via PRM.